A senior partner once caught a junior summarizing a data sheet in a claim chart, and the summary said slightly more than the document did. Reviewing a new tool, he asks whether it rewords evidence the same way. The `/claim-chart` skill in Anthropic's litigation-legal plugin instructs Claude to quote evidence in a patent claim chart verbatim. The rule, from Step 3 of the patent workflow, reads: "Character-for-character. No paraphrase. Cut at sentence boundaries and mark elision." An elision is an omission of words from a quotation. So when only part of a passage is needed, the cut falls where a sentence ends and the gap is shown. Since every cell is also pin-cited, the partner can compare each quotation against the original document during his review.